**Free page fetching with an untouched sandbox allowlist in Claude Code**

You may want page fetches to go through unprompted while sandboxed commands remain limited to the hosts already allowed. With that setup, asking Claude to fetch a page raises no prompt, but asking it to run a sandboxed `curl` to an unlisted host does. In auto mode that prompt is replaced: the host goes into the command's per-command allowed domains for the classifier to review. The setting that produces this behavior is `WebFetch` with no `domain:` part, allowed in `settings.json`:

```json
{"permissions": {"allow": ["WebFetch"]}}
```